The ip-legal `/clearance` skill in Anthropic's claude-for-legal repository includes a note on scandalous/immoral marks in its trademark knockout check. It states that after *Matal v. Tam* (2017) and *Iancu v. Brunetti* (2019), the USPTO no longer refuses registration on those bases. The skill identifies false connection under §2(a) as the surviving statutory bar in this zone, and it tells Claude to apply that bar and not to flag a mark under the ones that were struck down.